**Welcome note for a new engineer on the manuals assistant**

Our assistant answers questions about appliance manuals by giving Claude `search_result` blocks, the Claude Platform content type for citable documents. Four habits will save you time.

First, manuals contain diagrams, but the blocks cannot. The `content` array takes text blocks only, shaped `{"type": "text", "text": "..."}`, and images or other media are unsupported there. A page that is all diagram produces an empty string, which `text` does not allow, so our importer skips it.

Second, leave citation pleading out of prompts. With citations enabled, asking the question is enough; they show up on the reply's text blocks that use the manual. Be wary of the opposite request, though: telling Claude to answer in JSON alone might leave the response with few or no citations.

Third, our experimental Managed Agents build behaves differently from the Messages API build. Mark `citations.enabled` as `true` in every block the tool returns, and do not expect citations inside `agent.message` events, because those events omit them.

Fourth, change models only within the supported set. For Sonnet that means claude-sonnet-4-6, claude-sonnet-5, claude-sonnet-5-5 or claude-sonnet-5-6; for Haiku, claude-haiku-4-5-20251001 or claude-haiku-5-5. Opus options are claude-opus-4-5-20251101, claude-opus-4-6, claude-opus-4-7, claude-opus-4-8, claude-opus-5, claude-opus-5-5 and claude-opus-5-6. Fable offers claude-fable-5, claude-fable-5-1 and claude-fable-5-2, and Mythos offers claude-mythos-preview, claude-mythos-5, claude-mythos-5-1 and claude-mythos-5-2.